**An agent that works through scripts on a music catalog**

Someone maintaining a record label's catalog has an agent that fixes track metadata. He has been picturing its work as one direct tool call after another, with a single user of the shell, and wants to know whether that picture always holds.

It depends on the kind of session. Claude Managed Agents (beta, header `managed-agents-2026-04-01`) offers async tools. In a session with async tools, the agent calls its tools from scripts, and several scripts can use the shell. The shell is the one behind `bash`, the built-in tool in `agent_toolset_20260401` that runs bash commands in a shell session.

For the catalog agent, a session with async tools means he should not assume that only one script uses the shell.